**Decision guide: scoping a first Claude plugin**

A Claude plugin packages skills, commands, agents, and MCP connectors in one folder. Four questions settle most early choices.

*Which apps must it work in?* Chat on claude.ai, Cowork, and Claude Code don't all load every component, so pick the narrowest app you care about and design for that one. Skills and commands are safe choices because they load in all three.

*Should a task be a command if users are in chat?* It can be, with a change in behavior. Chat loads a command as a skill, and Claude applies it when it fits. In Cowork and Claude Code, the person runs a command by typing its name.

*Does it need a build step?* Most plugins don't, since they consist only of Markdown and JSON. For evidence, look at Anthropic's `knowledge-work-plugins` repository on GitHub (github.com/anthropics/knowledge-work-plugins), home of the role plugins listed in Anthropic's directory. Each is a working instance of the plugin layout. The `productivity` plugin is a compact first read, with four skills, an `.mcp.json`, a short manifest, and nothing to build. Copy how it is organized, not what it says.

*Will it go into Anthropic's directory?* If so, include a README of at least 40 words and a license, given as a `LICENSE` file or as the `license` field in `plugin.json`. At submission, the developer portal validates the manifest, README, license, and scripts.